**Carrying lessons from one rollout phase to the next**

An organization rolling out Claude Enterprise can pause at every phase to note the use cases that have appeared and the barriers still in the way. From there it decides what ought to be different in the phase that follows. The exercise is meant to be short and repeated, with the same three questions each time. Anthropic's name for this suggested check is a brief retrospective.